**Gamma, Miro, and Canva on Claude Design**

Gamma, Miro, and Canva are three partners that commented on their connections to Claude Design. Gamma said that anything designed in Claude can move straight into Gamma, fully editable. Miro said that connecting with Claude Design means a concept can land early on its shared canvas, ready for the whole team to refine and build on together. Canva said that it has seen users turn an initial prompt in Claude Design into real, usable work inside Canva's AI and design platform.